**Safe to overwrite my cached plugin records whenever the list call succeeds?**

*My sync mirrors `GET /v1/organizations/plugins` into a database and trusts any successful response. We use a customer-managed encryption key on Claude Enterprise. A colleague says that's risky, but surely the call would error if something were wrong.*

Your colleague has a point. During an outage of the customer-managed encryption key, Plugins API reads and lists normally keep succeeding. What changes is the content: `display_name`, `description`, `manifest_version`, `release_notes`, and `components` are returned as `null`, and this can happen on every plugin and version in the response.

A `null` in those fields therefore does not show that the plugin declared no value. Have the sync keep its stored values for them during an outage. The remaining fields are returned as usual, and a request can also return `503`.